**How to move from planning to building with Claude Code, following Thariq Shihipar**

Thariq Shihipar, a member of technical staff at Anthropic, wrote "A field guide to Claude Fable 5: Finding your unknowns," dated July 6, 2026. In it, "unknowns" means the difference between what you give Claude (prompts, skills, context) and the real codebase and constraints where the work has to happen. These steps cover his handoff from planning to coding.

**Step 1: Request a plan before any implementation.** When Shihipar thinks he is ready to build, he tends to have Claude put together an implementation plan that he then reviews.

**Step 2: Point the plan at what is likely to move.** The plan concentrates on the pieces most apt to change, such as data models, type interfaces or UX flows. That focus lets Claude surface things he might actually need to alter.

**Step 3: Set the order of the plan.** His example prompt asks for HTML, puts the tweakable decisions first and pushes routine work down:

```
Write an implementation plan in HTML, but lead with the decisions I'm most likely to tweak with: data model changes, new type interfaces, and anything user-facing. Bury the mechanical refactoring at the bottom, I trust you on that part.
```

**Step 4: Open a new session once the plan is satisfactory.** Shihipar does not continue in the planning conversation. He starts a new session and passes any planning artifacts to the prompt. Claude gets a fresh context window but still has all the information compiled during planning. He might, for example, hand over a spec file and a prototype and ask an agent to implement them.